**We're just starting with Claude Cowork. I assume the first job is building a bunch of skills and plugins for everyone?**

Not yet. In Anthropic's guide "Deploying Claude across your organization," the getting-started phase has a deliberately modest goal: moving a handful of people from Level 0 to Level 1. Level 0 means asking Claude questions. Level 1 means handing Claude a real folder of work and receiving a finished deliverable in return. Teams are not building skills or plugins during this phase. Their task is to find the two or three workflows where a Level 1 win is so obvious that the people who experience it will want to encode it afterward.